**What does retention mode `none` actually do on `bedrock-runtime`, and when is it off limits?**

With the mode at `none`, Amazon Bedrock blocks any model that would store requests or responses. You set it like this during zero data retention (ZDR) setup, in each AWS region you use:

```bash
aws bedrock put-account-data-retention --mode none --region us-east-1
```

These limits apply:

- Run it only in AWS accounts that have ZDR.
- Don't run it if a model you checked has `allowed_modes` without `none`. Contact your Anthropic account team.
- Don't run it if the account or project serves Claude Fable, because `none` can block Claude Fable. Contact the account team instead.
- If the account or a project is set up for Enterprise Frontier Safeguards, ask the account team before changing the mode.